A chess-coaching site is rolling back, and its engineer must write down how long idle sessions normally keep their files, so that the number can be put back later. The old release's config says one thing, and a colleague recalls another.

For a self-hosted Claude Managed Agents restore, the number to record is the usual workspace retention (`CMA_SANDBOX_WORKSPACE_KEEP` or `dispatcher.retentionDays`). An old release's files can omit it or carry an outdated value, so the engineer reads the newer release's `.env`, or runs this for every release of the sandbox chart:

```
helm get values <release> --namespace <namespace>
```

A `0` left over from an earlier pause, rollback or restore is temporary, so the value before it is recorded instead. When no value turns up, the engineer writes down `0`, unless it is certain that nobody ever set one.